Three audiences can receive a share of a member-owned Plugin from its owner in the Claude API. The share can reach the whole organization, meaning all of its members; it can go to an RBAC Group; or it can be granted to just one member. Shares given to any of these three audiences appear in the results of the List Plugin Shares endpoint, `GET /v1/organizations/plugins/{plugin_id}/shares`.